A draft brief section that marks each fact and each cite still awaiting verification is the deliverable of one Claude skill in Anthropic's claude-for-legal repository. To match the house format, tone and citation style, and to stay aligned with the case theory, Claude is instructed first to read both the theory and the style from `~/.claude/plugins/config/claude-for-legal/litigation-legal/CLAUDE.md`. These steps open `/brief-section-drafter`, the brief-drafting skill of the litigation-legal plugin.